While tuning a Claude-based pull-request review bot, an engineer edits scratch copies of the prompt in a temporary folder and saves a diff of those copies. The file names in that diff match nothing in the team's repository.

The claude-api skill's eval report expects a file named `change.patch` in each non-baseline variant directory, such as `v1/`. It is a unified diff of the harness files edited for that variant, and it must be cut against the user's real source paths. If the prompt lives at `bot/prompts/review.txt`, the patch names that path:

```diff
--- a/bot/prompts/review.txt
+++ b/bot/prompts/review.txt
@@ -1 +1,2 @@
 You review pull requests.
+Flag any change that lacks a test.
```

The report's Harness Changes panel draws its diff view from this file. When `change.patch` is missing there is no diff view, and the builder reports no error. The `baseline` directory does not need one.